"I thought nothing changed until 2027," Mei tells her IT admin. Her company sends Claude Code traffic through an LLM gateway, a proxy between Claude Code and the API, and her terminal keeps showing `Auto mode can't check actions in this session, so this one needs your approval`.

Auto mode normally has a classifier check actions before they run. Behind a gateway, approval prompts or denials can already replace Claude Code's own classifier requests before February 16, 2027, whatever `CLAUDE_CODE_AUTO_MODE_SERVER` is set to. Setting it to `0` doesn't stop them.

On v2.1.337 or later, the fix has three steps. The admin has the gateway pass the server's checks through. Mei removes `CLAUDE_CODE_AUTO_MODE_SERVER=0` if she set it, and `CLAUDE_CODE_DISABLE_EXPERIMENTAL_BETAS=1` if the gateway doesn't need it. Then she restarts Claude Code, because `/clear` isn't enough.